An allowlist of known fields in a Claude API gateway needs two entries for preserved thinking. The first is the request field `thinking.block_binding`. The second is a beta value in the `anthropic-beta` header:

```
anthropic-beta: thinking-binding-controls-2026-08-01
```

Without these entries, the gateway's users can't choose `"drop_block"`, one way of handling thinking that fails the prefix check, for instance after their own code summarizes or cuts older turns.